**Which events should my loop handle for a server-side fallback stream?**

*I want to print text live and finish with a line giving the model and why it stopped. Python SDK.*

Four event types cover it. Server-side fallback (beta, on the Claude API and Claude Models on Google Cloud (Anthropic managed)) retries a refused request on another model in the same call, so the loop tracks the model too:

```python
client = anthropic.Anthropic()

stream = client.beta.messages.create(
    model="claude-opus-5-6",
    max_tokens=1024,
    fallbacks="default",
    messages=[{"role": "user", "content": "How do I prevent buffer overflows in C?"}],
    betas=["server-side-fallback-2026-07-01"],
    stream=True,
)

model = None
for event in stream:
    match event.type:
        case "message_start":
            model = event.message.model
        case "content_block_start":
            block = event.content_block
            if block.type == "fallback":
                model = block.to.model
        case "content_block_delta":
            delta = event.delta
            if delta.type == "text_delta":
                print(delta.text, end="", flush=True)
        case "message_delta":
            print(f"\n{model} {event.delta.stop_reason}")
```

`message_start` supplies the initial model, `fallback` blocks replace it, text deltas get printed, and `message_delta` carries the stop reason.